The generated context in contextual retrieval is the snippet Claude is asked to write for each chunk of a document, and it describes document structure and relationships. Examples in Claude Academy's "Claude with Amazon Bedrock" course state which part of a report the chunk belongs to, what comes before and after it, and what the overall report covers. Another example snippet points out that an incident ID in the chunk is also mentioned in the report's Cybersecurity Analysis section.